**Q: So I've cloned the Claude Agent SDK Excel Demo and run npm install, and now I'm wondering where my key goes. Is setting an environment variable the only way?**

You have two options for giving the Excel Demo your Anthropic API key. The first is to set the environment variable named `ANTHROPIC_API_KEY` before launching the Electron app. The alternative is to start the app with `npm start` (or `bun start`) and enter the key when the application prompts you on first run.

A key is a prerequisite either way, and you can get one at console.anthropic.com. Anthropic intends this demo for local development only, not for production deployment or use at scale.